Sometimes a Model Context Protocol (MCP) server needs something from the user partway through a tool call. A missing parameter, a confirmation before a destructive action or a choice among ambiguous options can be gathered in a native form the client builds from a simple schema. Downstream OAuth, payments and credentials that should never pass through the MCP client go to a browser instead. These are the form mode and URL mode of elicitation. Anthropic reported in April 2026 broad support for form mode, with URL mode in Claude Code and further clients in progress.